The `default` segment in a Claude Managed Agents (beta) trace URL stands for the Default workspace. It is correct only when the API key is in that workspace; otherwise the workspace ID goes in its place. The full address is `https://platform.claude.com/workspaces/default/agents/sessions/{session.ID}`, and opening it shows the trace of that session. This C# line prints the link for a newly created `session`.

```csharp
Console.WriteLine($"Trace: https://platform.claude.com/workspaces/default/agents/sessions/{session.ID}");
```